A genealogy website written in PHP extracts details from old obituaries. For the age field, the developer wants both a label explaining the unit and a sane range, and wonders whether these need separate declarations.

A single attribute covers both. In the Claude PHP SDK's structured outputs, where a PHP class defines the schema that Claude's reply follows, one `#[Constrained]` can hold API-enforced and SDK-validated arguments together:

```php
#[Constrained(description: 'Age in years', minimum: 0, maximum: 150)]
public int $age;
```

The SDK sorts the arguments when it builds the schema. `description` is sent as part of the schema. `minimum` and `maximum` are taken out, appended to that same description, and then used by the SDK to validate the response. Claude receives an integer field whose description mentions the bounds of 0 and 150, while the range check itself runs on the PHP side and not in the API.